Once agent and environment files have been synced with Anthropic's `ant` CLI, a script often knows the file path but still needs the ID that Claude Managed Agents assigned. For an environment defined in `environments/cloud.yaml`, this line looks it up:

```sh
ENV_ID=$(jq -r '.resources["./environments/cloud.yaml"].id' claude-lock.json)
```

The lookup key matches the path printed in the `ant apply` plan, including the leading `./` in this example. Agents are found the same way. The values come from the `id` field of each entry under `resources` in `claude-lock.json`, the lock file that `ant apply` writes.